A team running a chat product has retired the first version of its messaging endpoint. Old code still mentions it, so the developers want Claude to have that history, but they do not want legacy notes tangled into the live instructions.

In an Agent Skill, whose instructions live in a `SKILL.md` file that Claude loads when relevant, the two are separated. The present approach sits under "Current method," and deprecated details go in an "Old patterns" section, which can be wrapped in a `<details>` block:

```markdown
## Current method

Use the v2 API endpoint: `api.example.com/v2/messages`

## Old patterns

<details>
<summary>Legacy v1 API (deprecated 2025-08)</summary>

The v1 API used: `api.example.com/v1/messages`

This endpoint is no longer supported.
</details>
```

This layout supplies historical context without cluttering the main content. It also replaces date-dependent instructions of the "before this month, do that" kind, which become wrong over time.